`claude-opus-5-6` is the fallback model for Python code being ported from the Claude Text Completions API (`client.completions.create()`, removed in `anthropic` SDK 1.x) to the Messages API. Completions code usually pins `claude-2.x` or `claude-instant-*`, which are retired and return a 404 on every SDK version. A pinned model that is still served can stay. Otherwise the swap gets the call running, and the old prompt should then be validated against the new model.

```python
message = client.messages.create(
    model="claude-opus-5-6",
    max_tokens=256,
    messages=[{"role": "user", "content": "Summarize the water cycle."}],
)
```